Nobody at the pottery studio can start a chat with the glaze-chemistry agent: creating a session fails with HTTP 400. The agent searches `glazes.example.com` and `kilns.example.org`, and it runs in a cloud environment that lists only the first.

Claude Managed Agents (beta header `managed-agents-2026-04-01`) checks the two lists against each other. When a cloud environment uses `limited` networking, each `allowed_domains` entry on an enabled web tool (`web_search` or `web_fetch`) has to be within the environment's `allowed_hosts`. One entry outside it makes session creation return a 400 error, and a session update that adds such an entry fails the same way.

There are two fixes. The developer can add `kilns.example.org` to `allowed_hosts`, or drop it from the tool's list so that the Python config entry reads:

```python
{"name": "web_search", "allowed_domains": ["glazes.example.com"]}
```